A consultant has two mailboxes linked to Apollo.io, one for her advisory practice and one for a training business. When she adds prospects to a campaign, the messages need to come from the right address.

The `sequence-load` skill, part of the partner-built Apollo plugin for Claude Code and Cowork, handles the sender in its third step. It lists the linked email accounts with the tool `mcp__claude_ai_Apollo_MCP__apollo_email_accounts_index`. What follows depends on the count. A single account is used automatically. With multiple accounts, the skill has Claude show them and ask which to send from.

Because she has two, she will see both and choose one. Her colleague, who has linked only one mailbox, gets no such question. The chosen account's ID is used later, at enrollment, as the value of `send_email_from_email_account_id`, and the sending address appears in the closing summary.